Claude Code background sessions, the conversations you dispatch from agent view (research preview) or start with `claude --bg`, rely on git worktrees to keep their edits apart. In a directory that isn't a git repository and has no `WorktreeCreate` hook configured, they write to the working directory directly and aren't isolated from each other. Avoid dispatching parallel sessions there that would edit the same files.